A margin of 90.2% separated multi-agent systems from single-agent systems, in favor of the multi-agent designs, on complex tasks that called for several independent directions to be pursued at the same time. The finding is Anthropic's own, drawn from its internal research. It is reported in the common architecture patterns chapter of the company's guide "Building Effective AI Agents."